A support-tools developer has one agent per product guide and routes questions with a long chain of if-statements that breaks whenever someone phrases a question differently. She wants a single entry point that chooses the agent.

The Claude Cookbook recipe "Multi-document agents" (published March 2, 2024) solves this with a top-level retriever in LlamaIndex, written in Python with Claude Opus 5.5 as the LLM. It first collects a list named `objects`, in which each `IndexNode` pairs a short description of a document with that document's ReAct agent. A vector index is then built over the list:

```python
from llama_index.core import VectorStoreIndex

vector_index = VectorStoreIndex(
    objects=objects,
)
query_engine = vector_index.as_query_engine(similarity_top_k=1, verbose=True)
```

The recipe sets `similarity_top_k=1`, and each test query goes to one specific agent. Its output reports the choice in lines such as `Retrieval entering Toronto: ReActAgent`.